No workspace ID appears among the environment variables of the example GitHub Actions job for `ant apply`, the `ant` CLI command that manages Claude API resources from files. The job can exchange its identity token without one because of how the Workload Identity Federation rule is configured: it is enabled for exactly one workspace. That workspace should be the one stored in `claude-lock.json`, the lockfile that records where the managed resources live.